Neither a link nor a Files API `file_id` will deliver a PDF to Claude where only base64 is accepted, so the file has to be encoded into the request. That is the situation on Claude Models on Google Cloud (Google managed), on Amazon Bedrock, and on Amazon Bedrock (bedrock-runtime). A different condition governs referencing an uploaded PDF by `file_id` on Microsoft Foundry, where the deployment must be of the Hosted on Anthropic kind.